**`Anthropic\Vertex\Client`**

`Anthropic\Vertex\Client` is the Anthropic PHP SDK class for Claude Models on Google Cloud (Google managed). An instance comes from the static method `::fromEnvironment()`:

```php
$client = Anthropic\Vertex\Client::fromEnvironment();
```

The class covers the Google managed offering. A second Google Cloud offering, the Anthropic managed one, has a different class in the same SDK, the beta `Anthropic\GoogleCloud\Client`.